**Microsoft Foundry for Azure, Claude Models on Google Cloud for Google Cloud**

Microsoft Foundry serves Claude through Azure-native endpoints, and billing runs through the Azure Marketplace. Claude Models on Google Cloud is the corresponding offering for Google Cloud customers. It is billed through Google Cloud, and its operator is either Anthropic or Google. Each offering lets an organization use Claude while keeping its existing cloud account and billing.